**Support reply: finishing paused turns in a nightly batch job**

*Question from a developer:* During the day our app calls `claude-opus-5-5` on Claude Models on Google Cloud (Google managed) with the Resumable Messages beta (`resumption-2026-10-08`). Some turns stop at `max_tokens` and return a resumption token. We want to collect those tokens and finish the turns overnight in a Google Cloud batch prediction job that runs in our separate data-processing project. Will that work?

*Reply:* No, and two independent rules stand in the way.

The first concerns the job type. A request inside a Google Cloud batch prediction job has no ability to send a resumption token. Since the token is what continues a paused turn, the batch route cannot resume these turns, whichever project hosts the job. The restriction also works in the other direction: a request that starts in a batch prediction job is never given a token.

The second concerns the project. On this platform a token is scoped to the Google Cloud project, which takes over the role that the organization and workspace play under the general rule. Your data-processing project did not receive the tokens, so it cannot use them, even through regular requests.

A workable version of your plan is a worker that sends ordinary, non-batch resuming requests from the project that the daytime app uses. Schedule it with the token lifetime in mind, because a resumption token expires 24 hours after the response that returned it. Store tokens somewhere without a size limit, as a token grows with the incomplete block.

Message threads are not an alternative for carrying the turn forward. They are the other capability that is absent on the Google managed offering, with or without Resumable Messages.